Two weeks into improving a Claude-powered assistant that answers tenants' maintenance questions, a developer feels stuck and wants to open the cases he set aside at the start, just to see what kinds of questions trip it up.

Those cases are the held-out test split, and in eval hill-climbing (running a fixed eval, reading failures, changing the app, running again) they stay closed. The analyzer, the step that reads transcripts and proposes the next change, works only from the train split. Nothing in a test case may shape a proposal. The headline result comes from the test set, as the score at the winning round compared with the starting point.

Once he has read test transcripts, he can no longer tell a real improvement from a prompt fitted to those particular cases. More ideas have to come from train failures.